**Q: I assumed Claude Code cloud sessions get billed for compute on top of my subscription, like renting a server. What's the hourly VM rate?**

There isn't one. Claude Code cloud sessions carry no separate charge for the cloud VM, the virtual machine that the session runs in. What a cloud session does consume is your plan's usage limits. It counts toward them alongside the rest of your Claude and Claude Code usage, so cloud work draws on the same limits as your other use of Claude and Claude Code. The plans that offer cloud sessions are Pro, Max, Ultra, and Team, plus Enterprise for users with a seat that includes Claude Code.